# Release log: four failed attempts to publish one plugin version

This illustrative log follows a Claude Enterprise team uploading a version through the Plugins API with `POST /v1/organizations/plugins/{plugin_id}/versions`. Each failure carried a code in `error.details.error_code`.

**Attempt 1: 403, `sandbox_egress_restricted`.** The team ran its upload script in a sandbox in which Claude runs code. A 403 can mean that the key lacks a scope, but this code names another cause: the sandbox has restricted network access. The team moved the script to its build server, because the remedy is to send the request from outside the sandbox.

**Attempt 2: 400, `unsupported_charset`.** The build server's HTTP client named UTF-16 as the charset in `Content-Type`. Uploads and `validate_archive` accept UTF-8, ISO-8859-1, US-ASCII, or no charset at all. The team dropped the charset.

**Attempt 3: 400, `cmek_key_disabled`.** This organization uses a customer-managed encryption key (CMEK), which encrypts a version's files, and the key was unavailable. The related code `cmek_key_network_blocked`, also a 400, reports an unavailable key as well. The request itself was valid, and restoring the key cleared the error.

**Attempt 4: 503, `registration_pending`.** This time the files were stored, but the plugin's skills could not yet be made available to members. The script's generic rule was to resend after any 503. The team stopped that loop, because an upload is not among the requests that are simply safe to repeat, and this code confirms that the files had already arrived. They turned to the entry for `registration_pending` in the Plugins API troubleshooting guide.